In one household, a father juggles school events and weekend plans while his daughter, a university student, prepares for a new course. Both ask whether Claude helps outside an office. Anthropic's April 15, 2025 announcement of Research with the Google Workspace integration lists personal uses for each of them. University students can work with Claude to analyze learning materials and notes from past courses while it searches for the latest academic research, interactive learning resources and expert explanations, producing personalized study plans. Parents can have Claude scan emails and calendar events to highlight important commitments while it searches the web for updated school calendars, local community events and weather forecasts that might affect family plans.